**Before and with Cowork: what Thomson Reuters' CTO says changed**

Joel Hron, CTO of Thomson Reuters, described to Anthropic several differences that Cowork, Anthropic's agentic product for non-technical knowledge work, made during the company's pilot. He cautioned that the company remained in pilot mode, while calling the early signals strong.

**Tailored survey insights.** *Before:* adapting analyses and client-ready materials to different audiences was manual, which capped how many tailored outputs a team could produce. *With Cowork:* the effort can be parallelized, so tailoring is far more efficient. Hron said Cowork "helps teams do work at a scale that was hard to justify before."

**NPS product analytics.** *Before:* teams spent hours manually stitching together spreadsheets and comments. *With Cowork:* they provide an Excel file of survey scores and written feedback with a prompt asking for quarterly comparisons, major themes, changes and a leadership summary. They receive a structured analysis and draft narrative suitable for shaping into a memo or presentation. People still validate the numbers and refine the narrative before anything is published.

**Non-developers.** *Before:* product, operations and business teams already used Claude Enterprise heavily. *With Cowork:* they gain structured workflow capability and can move further into automation and light prototyping on their everyday documents and data.

Hron drew a parallel with engineering, where Thomson Reuters was starting to experience such shifts with Claude Code. Cowork, he said, has the potential to drive a similar change in other parts of the business. He advised other enterprises not to count only time saved, because higher-quality work and previously impractical workflows are among the most important gains, and he argued that clear guardrails, approved connectors and explicit human-validation expectations speed a rollout up.